The beekeeping logbook's assistant saves hive observations so that they carry over between visits. One afternoon an admin retires the place where those notes live while an inspection chat is still open. The chat continues normally, yet none of that afternoon's observations turn up in the notes.

The notes were in a Claude Managed Agents memory store, and the admin archived it. Archiving a memory store blocks writes to it. A session (one run of the agent) that was already going keeps running, but its writes no longer reach the archived store. New sessions can't reference that store at all.

There is no unarchive, so the block is permanent. Let running sessions finish their writes before archiving a store, do it only on an explicit request, and never call `.archive()` on a production memory store as routine cleanup.